**Typing → between two figures counts as an arrow for a Pitch Agent deck, right?**

No. The formatting standards of the pitch-deck skill in Anthropic's Pitch Agent plugin (anthropics/financial-services repository) say that text-based arrow characters such as → and ⟹ should not appear in the final presentation. Arrows and flow indicators are optional, but if a slide uses them they have to be PowerPoint shape objects and not text characters. You can create them with PowerPoint's shape tools or through XML shape elements. For the XML route, the skill's `xml-reference.md` file covers the implementation of arrow shapes.